**`input: {}` is a placeholder**

`input: {}` appears in the `content_block_start` event when the Claude API streams a `tool_use` content block. The empty object only marks the block's slot in the content array and says nothing about the arguments Claude chose. Those come later, as `partial_json` string fragments inside `input_json_delta` events, and concatenating them builds the real value. The placeholder is an object while the fragments are strings, a difference in type that is by design. This holds for standard streaming and for fine-grained tool streaming alike.